**I've built coordinator-style agent systems before. With Claude models, is there a recognized pattern for having one model run the job while cheaper ones do the high-volume parts?**

That is the orchestrator-worker pattern on Claude Platform. An orchestrator model delegates bulk work to worker models, and the workers are the lower-cost models in the arrangement. It is one of two common multimodel strategies, which pair a lower-cost model with a frontier model so that most tokens are billed at the lower rate.

When choosing a worker, note that Claude Haiku 5.5 is the suggested starting model for the lowest latency and price, and its example use cases include subagent tasks and high-volume intelligent processing. Test candidates with your actual prompts and data, then weigh performance against cost.